# Who does what in a tool search turn: developer, Claude and the API

Three parties share the work when a Claude API request uses tool search, the feature that loads tool definitions on demand on Claude 4.5 and later models. The example here uses the regex variant, `tool_search_tool_regex_20251119`.

**The developer supplies the catalog.** Every request carries the full definition of every tool in `tools`, deferred or not. Adding `"defer_loading": true` to a definition withholds it from the context window until a search finds it, yet the API still needs it server-side to search and to expand references.

**Claude writes the search.** With the regex variant the input is a pattern. A plain `"weather"` finds names and descriptions containing the word. `"get_.*_data"` reaches both `get_user_data` and `get_weather_data`. `"database.*query|query.*database"` covers the two words in whichever order they occur.

**The API places the definitions.** It omits deferred tools from the system-prompt prefix. When a search finds one, the API adds a `tool_reference` block inline in the conversation and swaps in the full definition before passing it to Claude. No application code takes part in the expansion, as long as `tools` contains each matching definition.

**The API also builds the strict mode grammar.** On Claude 5.5 and earlier models, that grammar comes from the full list of tools, so pairing strict mode with `defer_loading` causes no recompilation.

**The developer runs the discovered tool.** The search call, the results, any text and the call to the found tool can all arrive in one response that stops with `stop_reason: "tool_use"`. The block to act on looks like this:

```json
{
  "type": "tool_use",
  "id": "toolu_01XYZ789",
  "name": "get_weather",
  "input": { "location": "San Francisco", "unit": "fahrenheit" }
}
```

The reply is an ordinary `tool_result` for `toolu_01XYZ789`.